# A conversation about two 503s that look alike

Priya is pairing with Tom on a client for the Compliance API's local session endpoints, which serve sessions that ran on users' machines.

**Tom:** The list call failed with `overloaded_error`, and so did a messages call. Same problem?

**Priya:** The type can't tell you. Those endpoints have four 503 conditions and they all use it, so this is a rare spot where we read the message: index unavailable, captured content, retention overrides, or unreadable tags. What did the list call say?

**Tom:** "The local-sessions index is temporarily unavailable. Try again shortly."

**Priya:** Transient. Load or some backend condition made listings unavailable for a moment. And the messages call?

**Tom:** "Captured content is temporarily unavailable. Try again shortly."

**Priya:** Usually transient as well, with an exception. If the organization uses a customer-managed encryption key and that key can't decrypt what's on the page, messages returns that body. Think of a key that was disabled, revoked or destroyed, or one that can't be reached. It persists for as long as the key is unusable.

**Tom:** Wouldn't that come back as `not_captured`, or at least with different text?

**Priya:** Neither. The API never uses `not_captured` for an unusable key, and the wording is identical in both cases.

**Tom:** Then how does the client know?

**Priya:** By counting. When the body keeps recurring on messages for an organization with such a key, treat it as persistent. We stop walking that organization's transcripts and check the key's status in the key management service.